Vambe's immediate focus at the time of its Claude Platform case study was Brazil, Latin America's largest market. Beyond geographic expansion, the Chilean conversational AI startup was exploring three areas: predictive customer insights, voice interactions for phone-based sales, and agentic workflows that coordinate both customer-facing and internal operations.